How you hold back PR Steward, Claude's agent for GitHub pull requests, depends on the scope. For all the pull requests you open, change your PR Steward settings on claude.ai, where you can turn it off or limit it. For just one pull request, there are two quick routes: take off the `claude-pr-steward-watching` label, or post a comment whose entire text is `@claude stop`.